Doctolib, the European healthcare company, had roughly 900 tech and product staff at the time of Anthropic's case study on its use of Claude Code. About 90% of them used Claude every day, the case study reported. It also stated that Claude Code remained the most-used AI tool in Doctolib engineering.